"Ask before acting" and "Act without asking" are the two permission modes in Claude Cowork. "Ask before acting" is the default: Claude pauses for the user's okay before each action that touches the outside world, such as sending an email, posting a message or sharing a file. "Act without asking" removes those pauses, so it should be chosen only for trusted tools and tasks. Permanent file deletion still prompts for approval in either mode.